**I'm about to open a Support ticket to get the ACS URL and Entity ID for our Claude–Google Workspace SSO. How long should I expect to wait?**

Skip the ticket, because Support isn't where those values come from. The ACS URL, the Entity ID, and the SCIM credentials for automated provisioning are all provided in the WorkOS setup flow, which lives inside your Claude organization's settings. That applies to Team plans, Enterprise plans, and Console organizations, though SCIM itself is available only on Enterprise plans and eligible Console organizations.

Start the SSO setup flow there first. Leave it open alongside the Google Admin console, since you'll copy values from the flow into Google and upload Google's IdP metadata XML into the flow.